**Login and device controls that protect consumer Claude data**

Requiring multi-factor authentication for remote access is one way Anthropic secures the data of people who use Claude Free, Pro or Max, or who use Claude Code from an account on one of those plans. Unique login credentials and strict rules for passwords serve the same goal, as do policies for mobile device management. All of these controls appear in the category that Anthropic calls System Security, alongside other measures.